**Dialogue: two engineers weigh removing a mark against deleting a profile**

"This customer is dropping Enterprise Frontier Safeguards (EFS) but staying on our platform," Ines said. "They won't use zero data retention (ZDR). Can I delete their Claude Platform user profile and create a fresh one?"

Kofi advised against it. "We still serve them, so the profile shouldn't change. Replacements also have to stay within the limit on changes. And if this were a customer keeping ZDR, we'd need them on a new, approved profile before deleting, because deletion removes the eligibility mark."

"What else does deletion cost?"

"Their linked workspace has to be archived, which is permanent. It detaches the bucket and stops requests, though not always at once. Files and message batch results aren't deleted, yet we could no longer download or delete them, so that work has to happen beforehand."

Ines asked for the lighter route.

"Move their traffic off EFS first. Then turn off **EFS eligible** on the profile in the Claude Console, or remove the mark with the API. The request is identical to the ZDR one."

"And `programs.efs` on the profile turns `null`?"

"Usually. Find out whether Anthropic also approved the customer's own EFS application. Our mark is separate from that approval, and removing it doesn't end theirs, so the field can keep its value or get it back. In that situation, EFS through us ends because the traffic moved."